Two questions recur throughout iterative eval work on a Claude-powered app: what should this round's analysis look for, and which metric defines when to stop? One early decision answers both. A climb meant to cut cost per request points its analyzer at cost every round and words its stopping condition in terms of cost, while a climb meant to raise the score does both against the headline metric. The decision behind the primary target and the stopping metric is the hill-climb's goal.